**Mixing Claude Opus 5.6 with other models under EFS on Amazon Bedrock**

*Our app routes between Claude Opus 5.6 and a couple of other Claude models on Bedrock. Someone told me that zero data retention means we can forget about storage for Enterprise Frontier Safeguards. True for the whole app?*

Only possibly, and only for one model. Enterprise Frontier Safeguards (EFS) on Amazon Bedrock, a beta feature, normally goes live once you connect your own Amazon S3 bucket. Before setting it up for Claude Opus 5.6, check how data retention works for that model on Bedrock. If AWS confirms that zero data retention is on for Claude Opus 5.6, that model needs no bucket. The confirmation doesn't carry over to the other models your app routes to. Ask AWS about those before you use them without a bucket.